A student's jurisdiction, exam format and weak subjects are read before any practice question is asked in a study session run by the law-student plugin of Anthropic's claude-for-legal repository. All three come from one file, `~/.claude/plugins/config/claude-for-legal/law-student/CLAUDE.md`. Loading it is an early step in the instructions for `session`, the skill that drills N questions on one subject as MBE-style questions, essays or flashcards.